The error message for a self-set spend limit on the Claude API, returned with HTTP 400 and type `invalid_request_error`, states when access resumes. A self-set limit is one that the organization chose below its usage tier's monthly cap. Waiting until the stated time is optional, because either raising the limit or removing it restores access sooner.